**An authenticated telemetry collector and a single path field**

Aisha, a site reliability engineer, wants Claude Desktop 3P to export telemetry to her team's OpenTelemetry collector, which expects a secret header. A script on each device can produce it, but some staff use macOS and others use Windows, so the script's location differs.

In the Enterprise Admin Console, Anthropic's hosted console for Claude Desktop 3P settings, a script that supplies a header for an OpenTelemetry collector goes in the **OTLP headers helper script** field. That field holds one path.

To give Windows users their own path, Aisha uses a permission policy, a set of settings that differ for one group. She keeps the macOS path in the organization-wide field. Then, under **Organization settings > People > Permission policies**, she adds a policy for the group of Windows users and sets **OTLP headers helper script** there to a full path under `C:\Program Files`, including the drive letter.